**Sending a custom system prompt as two separately cached blocks**

To get two text blocks with one cache breakpoint each, a TypeScript Claude Agent SDK app writes its custom system prompt as an array. Static strings come first, per-request strings come last, and a standalone element between them marks the split. That element is `SYSTEM_PROMPT_DYNAMIC_BOUNDARY`, imported alongside `query`:

```typescript
import { query, SYSTEM_PROMPT_DYNAMIC_BOUNDARY } from "@anthropic-ai/claude-agent-sdk";
```

In the options passed to `query`, where `instructions` is the same on every request and `ticketContext` differs each time:

```typescript
options: {
  systemPrompt: [instructions, SYSTEM_PROMPT_DYNAMIC_BOUNDARY, ticketContext]
}
```

The Python SDK has no array form. Amazon Bedrock, LLM gateways and similar setups need Claude Code v2.1.334 or newer, as do setups with pre-release capabilities disabled.